**What extra config does an `https://` route need?**

*Terse version: MCP tunnel proxy, upstream speaks TLS, defaults everywhere else. OK?*

Not yet. Out of the box `upstream.tls.ca_file` is unset and `upstream.tls.include_system_cas` is `false`, which leaves the MCP tunnel proxy without any trust anchor for the upstream MCP server's certificate. For `https://` routes, configure at least one of them:

- `upstream.tls.ca_file` points to a CA bundle used to validate upstream TLS.
- `upstream.tls.include_system_cas: true` makes the proxy trust the system CA bundle.

Setting both is allowed. Don't confuse these with `tls.cert_file` and `tls.key_file`, which hold the proxy's own server certificate and key. MCP tunnels on Claude Platform are in research preview.